**Decision guide: which system prompt form to use in the Python Agent SDK**

The `system_prompt` option of `ClaudeAgentOptions` can be written in several forms. Choose by what the prompt needs to do.

**You want Claude Code's system prompt, perhaps with additions.** Use `SystemPromptPreset`. It has two required fields, `"type": "preset"` and `"preset": "claude_code"`, and its optional `append` field carries further instructions. This form also offers the optional boolean `exclude_dynamic_sections`, which relocates per-user context such as the auto memory location out of the system prompt and into the first user message. Turn it on when you want better prompt-cache reuse across users and machines.

**You have your own short prompt.** A plain string does the job.

**You have your own prompt and need the `snapshot` setting.** Use `SystemPromptCustom`, with `"type": "custom"` and `prompt` both required. It is equivalent to the string form except that it can set `snapshot`, which controls whether the session reuses the prompt it recorded on its first request. It needs `claude-agent-sdk` v0.2.153 or later. The object form gives no relief on size, since `prompt` still reaches the CLI as a command-line argument.

**Your prompt is large.** Use `SystemPromptFile`, with `"type": "file"` and a `path` to the file that contains the prompt. The SDK maps it to `--system-prompt-file`. A string prompt travels on the CLI subprocess argv and meets OS limits before the SDK sends any API request:

| Platform | Limit | What it covers |
| :- | :- | :- |
| Linux | roughly 128 KB | a single argument; spawn fails with `Argument list too long` |
| Windows | roughly 32 KB | the whole command line |